**Surely `/brief incident` is supposed to hold off until all the facts are in? A legal brief with holes seems risky.**

It is told to do the opposite. For incident briefs, the `/brief` skill in Anthropic's legal plugin instructs Claude: "Speed matters. Produce the brief quickly with available information rather than waiting for complete information".

The holes are made visible in the report. The template's "Information Gaps" section lists what is not yet known and needs to be determined, and "Sources Checked" shows what was searched and what was not available. The skill also states that it does not provide legal advice and that qualified legal professionals should review briefings before they are relied upon.